**A colleague sends over an ID: is it the right kind?**

A contractor who can't open the Claude Console must get the workspace ID for Claude Models on Google Cloud (Anthropic managed) from a person who can. That person finds it in the Console under Settings > Workspaces. The prefix offers a check on the reply, because workspace IDs start with `wrkspc_`. A value in that form then goes into the environment variable `ANTHROPIC_GOOGLE_CLOUD_WORKSPACE_ID`.